**Worked Example: A Detection Enrichment Workflow with the CrowdStrike Falcon Fusion Plugin**

A user of the CrowdStrike Falcon Fusion plugin for Claude begins by describing the workflow to build. The plugin's Claude marketplace listing offers this sample prompt:

"Generate a Falcon Fusion workflow that will trigger from a Falcon Next-Gen SIEM detection. The workflow should hydrate the detection using an event query to get the full details of the detection. If a user, host, domain, url, file indicator, or ip indicator is found, enrich each in parallel using HTTP calls to VirusTotal or DomainTools. Summarize the enrichment across all the threat intelligence providers using an LLM completion action and then send an email formatted in HTML."

From a description like this one, the listing says Claude proceeds as follows.

First, Claude searches the action catalog for the right platform actions and resolves their IDs and parameters. Falcon Fusion action IDs are hex values that can be discovered only through a live API search, and the listing states that the plugin never substitutes placeholders or guessed values.

Next comes authoring. Claude writes the workflow YAML with the correct trigger configuration, which here is the Falcon Next-Gen SIEM detection, along with CEL expressions.

The enrichment steps in the prompt call outside services. The plugin handles HTTP actions that call external APIs, with VirusTotal, Slack and PagerDuty as named examples, using credential config references. It also handles inline Python scripts, which run directly in the workflow engine, although this particular prompt does not ask for one.

Finally, Claude validates the YAML, imports it to the user's CID (the import destination), and releases it for execution.